`bluesky-accessible-media` is one of the skills in Bluesky Posts Skills by Automations.app, a plugin in the Claude marketplace. It creates three kinds of output for organic Bluesky posts: human-readable media descriptions, alt text, and visual-copy QA (quality assurance). As with the rest of the plugin's fifteen workflows, it is instruction-only, with no live Bluesky integration and no posting.